**Our bootstrap server leaves out a key that's already in the MDM profile. Claude Desktop on 3P falls back to the profile's value, right?**

No. In Claude Desktop on third-party (3P), a response from your bootstrap server is the effective configuration whenever one is available. If the server is able to set a key and the response omits it, the app treats the key as unset and doesn't inherit the value from the profile. Include that key in the response if you want it applied.

One case works in the profile's favor. Where the profile sets only app-behavior keys, the app ignores the response's values for the keys that it takes from the profile alone.